Amara handles operations for a chain of climbing gyms that bills memberships through Stripe. She likes the idea of front-desk managers asking Claude about subscriptions in their channels, but she prefers to rehearse any new tool before relying on it.

When setting up the Stripe connector in Claude Tag, an admin should consider connecting Stripe test mode first. This is a suggestion, not a requirement, and it fits Amara's wish for a trial run.

The other advice for the credential stays the same: use a restricted key with read-only resource permissions, not the full secret key. One caution applies to a trial. The first credential added for a service from the **Claude's connectors** tab is on in every workspace and channel as soon as it is saved. If Amara wants the rehearsal to reach fewer people, she should check where a new connector applies before clicking **Connect**.